**I stepped away from my terminal with a `/goal` running, and when I came back Claude had started a turn by itself to look at a background command. I hadn't typed anything. What triggered that?**

You saw an idle check-in. When background work has kept a `/goal` waiting long enough for a check-in to come due (30 minutes by default), an interactive Claude Code session doesn't have to wait for your next prompt. Claude Code starts a turn on its own to deliver it. If the background work turns out to have stopped without reporting a result, Claude Code asks Claude to continue toward the goal.

Idle check-ins need Claude Code v2.1.236 or later. Non-interactive sessions, such as those started with `-p`, don't get them.